Setup instructions, a wrapper, a view definition, a Zap specification and an export specification are the five possible outputs when Claude for Manufacturing is asked to reach a new plant system. Which one gets made is decided by the tier of access that the target system actually supports. No dedicated connector has to be in place beforehand, since the work starts from what the system already exposes. The skill that behaves this way is called `custom-connector`.